**Stage 3 of the canva-creator example: caption drafts**

Stage 3 of the canva-creator skill's worked example, part of Anthropic's small-business plugin, is where Claude drafts captions. Each social post gets its own text, written in the voice that the approved brief sets, which for the sample boutique is warm and conversational with light humor. The owner approves the captions or asks for edits before anything is staged in HubSpot. Here the owner requests one change, adding the price to the end of the Jun 4 caption, and the caption is updated.